A backend developer, Hannah, keeps hitting friction when wiring sign-in into her MCP server. She wants to know where the community was meant to discuss that topic and where specific fixes were to be built.

SEP-1302 (created 2025-08-05, Final) split those roles in Model Context Protocol governance: Interest Groups discuss problems, and Working Groups produce deliverables. Its suggested migration path turned the Steering Auth group into an Interest Group plus several Working Groups: client-registration, improve-devx, profiles and tool-scopes. Under that plan, Hannah's general complaints belonged in the Auth Interest Group, while hands-on work belonged in one of the four Working Groups. Two other Steering groups were also mapped to Interest Groups: Security, perhaps accompanied by a Security Best Practices Working Group, and Transports. The plan was a suggestion awaiting each group's confirmation, and the SEP does not reflect changes made after finalization.